**Key management for contents kept between turns**

The server manages the encryption key when Claude Platform keeps a client's conversation, `system` prompt and `tools` in memory from one request to the next. That encrypted copy is what the API uses to rebuild the conversation before calling the model, and it is deleted no more than 1 hour after its last use. The copy is a message thread, created by a `/v1/messages` request with `thread`; the feature is in beta and is not eligible for zero data retention.